Someone who buys or sells on eno.vn, a Vietnamese marketplace, and wants to handle that work from Claude Code can use a plugin made for it. Searching what is listed, replying to chats and offers, and operating a shop on the site are the tasks it supports. The plugin is called Eno.vn and is listed among the Claude marketplace plugins.